**Q: Am I right that Claude for Manufacturing onboarding only lists connector options for unsupported systems and won't hook them up itself? Can I skip that part for now?**

A: Correct, and yes, you can skip it. The `onboarding` skill reports options and never connects. For systems outside its four supported connectors (Microsoft 365, Oracle NetSuite, Infor M3, Autodesk Fusion), it gives no setup steps, attempts no connection and takes no credential, because connector auth is always owner-initiated. Your plant chooses a route, and the `custom-connector` skill does the work. Step 12, where these options are reported, is deferrable. Saying "later" ends it, and each system stays on the gaps list of missing items, marked "connector options not reviewed".